**Sharing Claude work outside an organization**

Sending slides, designs, dashboards, or animations made in Claude to outsiders, or to anyone holding the link, depends on an admin permitting it. Inside the organization, team members and Claude can edit one doc, deck, design, or dashboard together. Admins also decide which templates their organization uses. Anthropic listed these capabilities on October 8, 2026, along with support for CMEK, meaning customer-managed encryption keys, in Claude Artifacts.